**Retrying after a refused link**

*Claude linked billing, link refused. What does my callback get, and how do I retry?*

When linking in Claude Platform OAuth linked billing (beta) ends in `access_denied`, the browser comes back to your redirect URI carrying `error=access_denied` along with the `state` value your app supplied. Use that `state` to work out which attempt failed. No connection, meaning the record that ties the customer's Claude organization to one of your user profiles, is made in this case.

For a retry, create a new pushed authorization request and send the person to approve with it. Don't reuse the earlier one, because each `request_uri` works once and expires 10 minutes after you create it.